To feed fake file contents to a Claude Code mod under `claude plugin test`, compare only the end of the path, since the stub (the test's stand-in for Claude Code) is handed an absolute one in `e.path`. A function like `($, e) => ({ value: e.path.endsWith('notes.md') ? '# Notes' : '' })` answers `$.fs.read`. Stored values are supplied by key instead: with `saved` as a map the test creates, `on('store.get', ($, e) => ({ value: saved.get(e.key) }))` answers the mod's `$.store.get`.